A 10,000-token thinking budget on Claude Sonnet 4.6 gives way to a named level on Claude Sonnet 5.6. In the Python SDK, the Messages API call gets the new model ID, switches its thinking type to adaptive, and picks one of `"low"`, `"medium"`, `"high"`, `"xhigh"` or `"max"`. The chosen level is passed as `effort` inside `output_config`.

```python
# Claude Sonnet 4.6
client.messages.create(
    model="claude-sonnet-4-6",
    max_tokens=16000,
    thinking={"type": "enabled", "budget_tokens": 10000},
    messages=[{"role": "user", "content": "..."}],
)

# Claude Sonnet 5.6
client.messages.create(
    model="claude-sonnet-5-6",
    max_tokens=16000,
    thinking={"type": "adaptive"},
    output_config={"effort": "medium"},
    messages=[{"role": "user", "content": "..."}],
)
```